**The ticket-deflector gotchas file on false refund claims**

The gotchas file for ticket-deflector, a customer-reply skill in Anthropic's small-business plugin, explains why data gaps must be visible at the point where they affect the message. A data gap is information the draft depends on that could not be found. The file's case is a refund: if PayPal has no matching transaction and the draft nonetheless says "your refund of USD 64.00 is being processed," the business owner will send the customer a false claim.